Reaching a tool use limit or a compaction limit in a session gained dedicated error types in the Anthropic TypeScript SDK on 2026-11-02: `tool_use_limit_reached_error` for the first and `compaction_limit_reached_error` for the second. They shipped in version 1.4.0, the release that also delivered generally available (GA) methods covering role-based access control (RBAC), spend limits and analytics.